**Why a response ended: `stop_reason` in the beta Claude Messages API**

Each message returned by the beta Claude Messages API (`POST /v1/messages`) has a `stop_reason` field that records why the response stopped. Ten values are possible: `end_turn`, `max_tokens`, `stop_sequence`, `tool_use`, `pause_turn`, `server_timeout`, `compaction`, `refusal`, `model_context_window_exceeded` and `schema_enforcement_failed`. The field is null in exactly one place, the `message_start` event of a streaming response.

Two of the values concern limits, and they are easy to confuse. A `max_tokens` stop means the response reached either the `max_tokens` limit set in the request or the model's own maximum. A `model_context_window_exceeded` stop means the model reached its context window limit.

The value `stop_sequence` appears when the model generated one of the custom strings supplied in the request's `stop_sequences`. The response also has a separate field called `stop_sequence`, which then holds a non-null string telling the caller which of those strings was generated. An application that supplies several sequences reads this field to tell them apart.

Two further values describe something other than the model finishing its turn. With `pause_turn`, the API has paused a long-running turn, and the caller continues it by sending the response back as-is in another request. With `refusal`, streaming classifiers have intervened to handle a possible policy violation.

The ordinary cases are `end_turn`, where the model reached a natural stopping point, and `tool_use`, where it called one or more tools.